A parser for Claude project file uploads in the Claude Compliance API feed (`GET /v1/compliance/activities`) has five cases to handle for one particular field. The field can contain `"circuit_breaker_tripped"`, `"failed_open"` or `"unspecified"`, it can be null, or it can be left out entirely. That field is `inference_hooks_not_checked_reason`, and it appears on activities of type `claude_project_file_uploaded`, as in this excerpt:

```json
{
  "type": "claude_project_file_uploaded",
  "inference_hooks_not_checked_reason": "failed_open"
}
```